Ingrid builds a tool for a translation agency. She wants several specialized helpers defined in her application code, and one of them, the editor, should lead the main conversation.

Two similarly named options of `query()` in the TypeScript Agent SDK cover this. The plural `agents` is a record that maps names to `AgentDefinition` objects, and it defines subagents programmatically. The singular `agent` is a string naming the agent for the main thread. Both default to `undefined`.

```typescript
import { query } from "@anthropic-ai/claude-agent-sdk";
import { editor, glossary } from "./my-agents"; // her AgentDefinition objects

for await (const message of query({
  prompt: "Review this draft",
  options: { agents: { editor, glossary }, agent: "editor" },
})) {
  console.log(message);
}
```

The name given to `agent` has to refer to a defined agent. It must be defined either in the `agents` option, as above, or in settings.